**Identifying a Purview label and its tenant in Inference hooks**

To match an uploaded file's label, a Claude Enterprise AI security server compares GUIDs from the Inference hooks file frame, the request sent for uploads under the beta file checks. Both GUIDs arrive lowercase with no braces. The one identifying the label is `label_id`, a string. The one identifying the tenant named by the label is `entra_tenant_id`, a string that becomes `null` unless exactly one tenant is named as a GUID. These two fields sit on a label whose `type` is `"mip"`, which marks a Microsoft Purview Information Protection label.

```json
{
  "type": "mip",
  "label_id": "33333333-3333-3333-3333-333333333333",
  "entra_tenant_id": null
}
```